**Q: I'd like to model my own Python MCP server on the one Anthropic tests tunnels with. What does that code look like?**

Here is `hello_server.py` from the quickstart for MCP tunnels, a research preview on Claude Platform:

```python
from mcp.server import MCPServer

mcp = MCPServer("hello-server")


@mcp.tool()
def hello(name: str = "world") -> str:
    """Say hello to someone."""
    return f"Hello, {name}!"


if __name__ == "__main__":
    mcp.run(transport="streamable-http", host="0.0.0.0", port=9000, stateless_http=True)
```

The pattern is to create an `MCPServer`, mark a function with `@mcp.tool()`, and run over the `streamable-http` transport on `0.0.0.0` port 9000 with `stateless_http=True`. Its container installs the `mcp` package when it starts and then launches the script:

```yaml
command: sh -c "pip install --quiet mcp && python hello_server.py"
```